Trying a different model in just one session of the Claude Managed Agents beta drops the `effort` configured on the agent, because the new `model` value replaces the agent's `model` object in full. The fix is to state `effort` in the replacement object, as in `{"id": "claude-opus-5-5", "effort": "high"}`. The agent itself is not modified. This mechanism is the session override, and it also applies to `system`, `tools`, `mcp_servers` and `skills`.